Outbound traffic on port 7844, TCP and UDP, to `198.41.192.0/19` or `2606:4700:a0::/44` is what the cloudflared connector produces in an MCP tunnel deployment on Claude Platform, a feature in research preview. Cloudflare runs the network behind those addresses, while the tunnel carried over it is provisioned and controlled by Anthropic. The Cloudflare servers in those ranges are called the tunnel edge, sometimes shortened to "the edge".